**Lab procedure: checking whether a coverage prompt recovers lost findings on Claude Opus 4.8**

*Purpose.* To test whether a code-review prompt is causing Claude Opus 4.8 to under-report bugs, and whether new wording fixes it. Recall is the share of real bugs reported, precision is the share of reports that are real, and F1 score combines the two.

*Step 1.* Pick a subset of your evals or test cases and run the current prompt on it.

*Step 2.* Look for the telltale pattern of an overly cautious prompt: the model digs into the code as deeply as ever but turns fewer of those investigations into findings, particularly for bugs of lower severity. In this pattern precision is typically up and measured recall may be down.

*Step 3.* Substitute the recommended prompt:

```text
Report every issue you find, including ones you are uncertain about or consider low-severity. Do not filter for importance or confidence at this stage - a separate verification step will do that. Your goal here is coverage: it is better to surface a finding that later gets filtered out than to silently drop a real bug. For each finding, include your confidence level and an estimated severity so a downstream filter can rank them.
```

You may run it even when no verification step exists.

*Step 4.* If your harness does have a verification, deduplication, or ranking stage, keep the explicit statement that the finding stage is for coverage and not for filtering. Taking confidence filtering out of the finding step often helps.

*Step 5.* Rerun the same subset, compare recall or F1, adjust the wording, and repeat.